The S&P Global funding-digest skill permits two semantic colors, meaning colors that signal something about the data, on its funding recap slide, and says to use them sparingly. Muted red `C0392B` marks down rounds or negative signals and may appear only as a small dot, tag or single-word highlight, never as a fill or background. Muted green `2E7D32` marks standout positive metrics, such as a new unicorn or an outsized round, with the same minimal usage. When no data point warrants an indicator, the skill says to use no color at all: "A fully monochrome slide is perfectly correct."